**How free-form fields are protected from abuse**

To stop free-form fields from being abused, the MCP Registry (the official catalog of metadata for public Model Context Protocol servers, still in preview) constrains them in two ways: their length is strictly capped, and their contents are validated with regular expressions. A publisher filling in free text for an MCP server listing therefore has to stay within both constraints. Among the registry's anti-spam measures, this pair of controls is known as character limits and validation.